An animation house keeps its render farm, asset database and job logs on servers in its own machine room. A pipeline developer wants long-running agents whose definitions and past runs sit beside those logs, and has started writing an agent server from scratch.

Self-hosted Claude Managed Agents, which launched on November 12, 2026, covered that layout. The organization ran the whole Managed Agents service on its own infrastructure, which went further than running only self-hosted sandboxes. Agents, sessions and session history were stored on that infrastructure too.

Model requests still left the server and went to a model provider. The organization chose the provider, and Anthropic was the default. To request access, an organization contacted its Anthropic account team.